Continuing an earlier conversation in the Claude Agent SDK for TypeScript is done with `resume`. Feeding earlier messages back in through the input is on its way out: release 0.3.345 began warning when a `query()` prompt stream or a `streamInput()` call carried messages of type `assistant` or `compact_boundary`. Those inputs were deprecated in that version, and a future release will reject them outright rather than warn.